An old tunnel that's waiting for its replacement still needs upkeep. For an MCP tunnel in Claude Enterprise whose page shows "This is a beta tunnel", an administrator confirms that renewal is running, on Helm or on Docker Compose depending on the install. The thing being renewed has a 90-day lifetime: it's the old tunnel's server certificate.